# Version checklist for `claude remote-control` flags

The flags of `claude remote-control`, the Claude Code command that serves local sessions to claude.ai/code and the Claude app, depend on the installed Claude Code version.

| Version | Flag | Status |
| - | - | - |
| v2.1.200 or later | `-c`/`--continue`, `--session-id <id>` | Available |
| v2.1.273 or later | `--chrome`, `--no-chrome` | Available |
| v2.1.282 or later | `-d`, `--debug[=<filter>]` | Available |
| v2.1.302 or later | `--help` | Prints flags without an eligible sign-in |

- [ ] **Resuming.** `--continue` brings back the session that the directory's last server started with, in place of a new one, and `--session-id` brings back one session by ID. Pick only one of them, and drop `--spawn`, `--capacity`, and `--create-session-in-dir` from that command.
- [ ] **Chrome.** These flags switch Chrome integration on or off in the sessions that the server creates, which lets Claude use Chrome on your machine while you are on another device. If you pass neither, Chrome starts off in the pre-created session and in sessions you open from claude.ai/code or the Claude app, even when you enabled Chrome by default. Sessions started for project threads obey that default setting, except in `bypassPermissions` mode.
- [ ] **Logging.** Write a debug filter only with an equals sign, as in `--debug=bridge:api,bridge:work`. The related `--debug-file <path>` writes debug logs to a file, and `--verbose` shows detailed connection and session logs.
- [ ] **Help.** `claude remote-control --help` lists the flags in the terminal. Versions before v2.1.302 answered with an error when no eligible sign-in existed.